**Deciding whether the SignalWire plugin fits a project**

Three questions help a developer compare a project with what the SignalWire plugin's listing in the Claude marketplace says it offers.

*Is the application being built on SignalWire, and of what type?* The plugin is meant for SignalWire applications specifically. A project matches its stated purpose if it is an AI agent application, a video application, a messaging application, or a voice application.

*Which part of SignalWire does the work touch?* A developer who is writing a call flow will find SWML call flows among the covered topics. Someone working with functions will find SWAIG functions there. For work through an API, the plugin covers the REST APIs, and for work with a software development kit (SDK), it covers both the Server SDK and the Browser SDK. When an application misbehaves and the task is to find out why, debugging is also a listed topic.

*Is the application headed for production?* The listing claims two things that bear on this question. It says that the plugin includes production patterns, and it says that the plugin includes "the traps to avoid."

As an example, consider a team that is building a SignalWire voice application with an SWML call flow and wants to know the pitfalls before release. The application type, the topic, and the concern about traps all appear in the plugin's description. The listing is at claude.com/marketplace/plugins/signalwire.